**`sandbox_egress_restricted` on Update Federation Issuer**

`sandbox_egress_restricted` is an error code that the Claude API's Update Federation Issuer endpoint can return, with HTTP status 403. The code appears in the response body as the value of `error.details.error_code`. The endpoint, `POST /v1/organizations/federation_issuers/{federation_issuer_id}`, partially updates a registered external OIDC identity provider, and like any method it can also return the general HTTP errors.